**Does a plugin track its latest version?**

By default it does: in a Claude Enterprise organization, the version of a plugin served to members normally moves along with the newest one. To confirm that a given plugin is in this unpinned default state, look for a value of `false` in one field of the Plugins API's plugin object. Go and C# code reads it as `ServedVersionPinned`, PHP and Java code as `servedVersionPinned`, and the JSON response names it `served_version_pinned`.